When a user requests a cue draft, or wants a presentation built from notes with a private preview, the Cue — Beyond Slides plugin in the Claude marketplace has a component whose listed uses include those cases. The component makes new animated presentations, pitch decks, workshop slides and print-ready documents in cue, and it revises them too. On the plugin's listing, this component is named cue-decks.